An entrepreneur or business owner with little technical background may want a fitness tracker, or a specialized tool for the business. Hostinger set out to let such people describe the idea in natural language and get back a functioning application tailored to their specific needs. The AI-powered website and web app builder it created for this purpose, by partnering with Anthropic, is called Hostinger Horizons, and it converts prompts into fully functional online presences.